The `/health` endpoint of the research agent server in Anthropic's claude-cookbooks repository is a liveness check. In the hybrid mode of Tier 1, Local Docker, where a FastAPI server runs in the container, that server listens on port 8000, and the endpoint can be called from another shell:

```bash
curl http://localhost:8000/health
```

Under the repository's interface contract, `GET /health` returns status 200 with the body `{"status": "ok"}`.